# What a Claude Skill Is Made Of

Skills are the feature that lets a person teach Claude a specific workflow, tool or process. A skill works as a playbook that Claude can consult whenever a particular kind of help is needed. One skill might produce reports in a company's own format, another might clean and use data the way its author normally does, and a third might pull and analyze CRM data by the author's method.

Each skill bundles up to three kinds of content:

- **Instructions**, which explain the process.
- **Reference materials**, which are files that Claude consults or uses in its output.
- **Scripts**, which are executable code files that Claude can run.

On disk, these parts sit together in one folder. A folder called `my-skill-name`, for example, holds a file named `SKILL.md` next to three subfolders named `scripts`, `references` and `assets`.

`SKILL.md` is the instruction file, and every skill needs one. It has two parts. The top states the skill's name and what the skill does. Below that come clear instructions for carrying out the task.

The two parts serve different moments in a conversation. Claude reads the name and the statement of purpose first, and uses them to decide whether or not to load and use the full skill. The instructions underneath guide the work once the skill has been loaded. A skill for analyzing CRM data therefore needs an opening that identifies it as such, as well as a body that explains how the analysis is done.